`claude-science stop` is the command that shuts down the standalone Claude Science app on a server, and it comes first when you export the app's chats with Claude Code. On any machine, the app has to be fully quit before the export.

```
claude-science stop
```

Next, start Claude Code on that same computer or server and paste in the prompt that asks it to export your chats. If you launched the app with `--data-dir` or `--config`, add the path of your data folder to that prompt. This route is for people who are allowed to use Claude Code with those chats.